While adding Zoom Contact Center to a furniture shop's website, front-end engineer Aisha finds two similarly named keys in her team's configuration template and cannot tell them apart. The Contact Center reference in the Zoom plugin, published in Anthropic's knowledge-work-plugins repository, separates them by mode and purpose.

`ZCC_CAMPAIGN_API_KEY` belongs to campaign/web embed mode and provides campaign authorization for web embed. `ZCC_WEB_API_KEY` belongs to Web SDK/embed mode and is used for client-side Contact Center embed initialization, the step that starts the embedded component on the client. Aisha should therefore match the key to the mode she is using.

Location will not distinguish them, because both are found in Contact Center Admin -> Campaign Management -> Web and In-App -> Embed Web Tag. The reference also cautions that campaign keys should be kept out of client-side source control.